Classic projects are the Claude projects that existed on Team and Enterprise plans before the redesigned experience arrived in beta on November 30, 2026. They are folders that group chats together with files and instructions, and the member starts each chat. Classic projects keep working as they did, members can still create them, and they appear in one list together with the new kind of project.